**I have some money to spend on finding Claude API speedups. Does having an eval change how I should use it?**

Yes, it changes the plan. With an eval, spend the budget on a measured search over candidate changes, cut down to fit the amount. Expect a small budget to buy directions with rough sizes, and say so when you report.

Without an eval, put the money into timing the changes most likely to matter, plus the cheapest quality check your project allows, such as old and new outputs side by side on a sample of real inputs. Label every one of those results "quality not checked" and report directions, not wins. An unattended `/claude-api latency-optimize` run with a named budget follows the same split.